A small insurance brokerage has a Go service that hands policy documents to Claude. The developer started writing a separate wrapper for each kind of file, with a struct that fills in a media type string and a type label by hand, and the wrappers keep drifting apart.

The Anthropic Go SDK for the Claude API already covers this with one function. `anthropic.NewDocumentBlock` is a generic helper for PDF and document input, and it takes any document source type. A source is the struct that says where the content comes from, such as `anthropic.Base64PDFSourceParam`. The `MediaType` and `Type` fields on that source are filled in automatically, so the developer supplies only the content.

```go
block := anthropic.NewDocumentBlock(anthropic.Base64PDFSourceParam{Data: b64})
```

Here `b64` holds the base64-encoded PDF. The hand-written wrappers can be deleted, and every kind of source goes through the same call.